# Three situations from MCP tunnel deployments, with the right first move

Each case concerns a Claude Enterprise MCP tunnel deployed with Docker Compose. The tunnel's proxy needs a server certificate from a certificate authority (CA) that the tunnel trusts, and there are three options. With "Setup token", the setup component creates the CA and the certificate, using the beta tunnel certificate API to add the CA. With "Your own CA", setup reads a CA that you created from `data/own-ca`. With "Your own server certificate", you issue the certificate and no setup component runs.

**An Owner created a setup token last week, and the team now prefers its own CA.** Deal with the token first: have it revoked and check the CAs on the tunnel. The same order applies to "Your own server certificate".

**Two clusters already share a CA made for "Your own CA", and a Compose install is joining.** Reuse that CA, provided that it is active on the tunnel and setup hasn't refused it. Take its `ca.crt` and `ca.key`, skip the steps that create a CA and add it to the tunnel, and continue with pointing setup at it. After setup, delete your working copy of `ca.key` and leave the one in `data/own-ca`.

**A developer wants to route an internal MCP server that has no authentication.** Decline until the server requires OAuth, because routes go only to MCP servers that do and, if sign-in needs it, to their authorization server. Once OAuth is in place, find out where that authorization server is. It needs its own route if it is inside your network or if its source-IP allowlist blocks Anthropic.